**My script sorts Claude rate limits by `group_type`. A colleague says that field only went away for workspace limits and the organization ones still have it. True?**

Your colleague has half of it. In Claude API version `2026-10-21`, the Admin API no longer returns `group_type` in any of these three places:

- organization rate-limit entries
- workspace rate-limit entries
- the response to setting a workspace's rate limits

The replacement is `group.type`. Note the dot: the value is the `type` field nested in `group`, so the script needs a nested lookup, and swapping one flat key name for another won't work. Apply the change to the organization and workspace code alike, including whatever reads the result after updating a workspace's limits.